**Do lawyers on Legora have to stick to a fixed set of workflows, or can they build their own?**

They can build their own. According to Anthropic's customer story on Legora, a legal technology company that runs Claude throughout its platform, Claude's flexibility lets Legora users create custom workflows tailored to specific legal practices and to particular client requirements. The story contrasts this with rigid AI solutions, which it says force companies into predefined patterns. Flexibility was one of the qualities Legora looked for in a model, since its platform had to keep up with changing client needs.